**Q: Commas work as separators in my Claude Code tool hooks, so I wrote `rate_limit, server_error` for `StopFailure`. Same rule everywhere, isn't it?**

Not for that event. `StopFailure` and `FileChanged` use a narrower exact-match set than other Claude Code hook events: letters, digits, `_`, and `|` only. A hyphen, space, or comma in a matcher for those two events keeps it on the regular-expression path, so your comma doesn't split the value into two error types. Only `|` separates alternatives there, so write `rate_limit|server_error`. Every other event with matcher support accepts `|` or `,`.

`FileChanged` has a further exception. Its matcher supplies literal filenames to watch, such as `.envrc|.env`, and the event doesn't follow the normal matcher rules when it builds its watch list.